A developer who has already settled on a chat workflow for Zoom may need background on messaging as a user, chatbots, rich cards, buttons, slash commands or chat webhooks. That need is greatest when the difference between the Team Chat API and the Chatbot API matters. The partner-built Zoom plugin in Anthropic's knowledge-work-plugins repository on GitHub provides a Zoom Team Chat reference skill for this stage, named `build-zoom-team-chat-app` and called with `/build-zoom-team-chat-app`.